A staff engineer at a growing online retailer keeps explaining the same house conventions to new colleagues: how the team names things and how it structures a module. She would like those conventions written down in the company's code review tooling, and she would like to maintain them from the place where she already writes code.

The Greptile plugin for Claude Code lets users define and manage custom coding standards and patterns for their organization. Greptile is an AI-powered code review agent that integrates with GitHub and GitLab, and the plugin is listed on the claude.com marketplace. After setting up a Greptile API key, she can define her company's standards and manage them as they change, all from Claude Code. The plugin also lets Claude Code users search the organization's knowledge base and coding patterns.